Text from an agent's session can end up in two outside places on self-hosted Claude Managed Agents: the search service behind the inference provider, and the websites that the agent reads. It travels inside search queries and inside the URLs that get fetched. The features that open this path are the web tools, `web_search` and `web_fetch`, which are off on a self-hosted server until they are enabled.